Now and then, a market-research summarizer running on Claude Sonnet 5.6 declines an analyst's request, and the product shows an apology with nothing else. The team's workaround is a support note telling analysts to try again later.

Claude Platform covers this case under refusals and fallback: when the requested Claude model declines a request, another model can supply the answer. The team can use server-side fallback, client-side fallback, or a retry in its own code.

An entry in a `fallbacks` list must be a permitted fallback model of the requested model, and so must a retry that redeems fallback credit. For Claude Sonnet 5.6, those models are `claude-sonnet-5-5` and `claude-sonnet-5`. A model that the team can't access counts as not permitted. Claude Haiku 5.5 is an exception: it has no server-side fallback and no fallback credit.

Once another model answers, later turns should stay on it.